Fashion partners were the first focus of an AI assistant that a Korean home shopping operator introduced in October 2024. Coverage then widened, and as of January 2025 it included further product categories, among them home appliances and discretionary items. Anthropic's case study gives this timeline for Lotte Homeshopping and its assistant Moni, which runs on Claude and supports the company's quality assurance process.